The custom OpenTelemetry collector export in Claude for M365 leaves out the text of Claude's chat replies by default, even though it carries prompt content, document references, and tool inputs and outputs. One exception exists: when an administrator-managed settings document delivers the collector and selects reply text as a content category, that text is included.